**Letting Claude use a Microsoft 365 tool without asking, on a personal account**

A person who connects a personal Microsoft account to Claude on a Free, Pro, Max, or Ultra plan can choose to let Claude use a connector tool without asking first. The permission that does this is called "Always allow", and the limits that Claude's Microsoft 365 connector sets on it leave personal accounts out. Other controls on write tools stay in place for these accounts, namely the attachment restriction, rate limits, and attribution.